Riders of a bike-share service report broken brakes and flat tires through an app, and a developer wants Anthropic's newest Haiku model to sort those reports by repair type. Her config file has an empty field for the model name, and a teammate is guessing at spellings with dots and date stamps.

No guessing is needed. The model is Claude Haiku 5.5, which was released on October 7, 2026, and on the Claude API its model ID is:

```
claude-haiku-5-5
```

The model ID is the exact string that selects a model. This one is all lowercase, writes the version as `5-5` with a hyphen, and carries no date. Sorting short repair reports is classification, one of the high-volume, latency-sensitive tasks Claude Haiku 5.5 is built for. On Amazon Bedrock the ID differs, since it takes a prefix.